A student has calculated after-tax operating profit for a manufacturer and now needs the cash figure that actually gets discounted. He is unsure what to add, what to subtract, and what drives each line.

The free cash flow (FCF) build in the dcf-model skill of Anthropic's financial-services repository, which Claude follows for discounted cash flow (DCF) models, sets this out. Unlevered FCF equals NOPAT (net operating profit after tax) plus D&A (depreciation and amortization), minus CapEx, minus the change in net working capital (NWC). D&A and CapEx are projected as a percentage of revenue, while the change in NWC is a percentage of the change in revenue. The template's 2024E formulas are:

```
(+) D&A        =E29*$E$21
(-) CapEx      =E29*$E$22
(-) Δ NWC      =(E29-D29)*$E$23
Unlevered FCF  =E57+E58-E60-E62
```

Row 29 is revenue, and `$E$21` to `$E$23` are the three percentage assumptions.